A client speaking Model Context Protocol (MCP) version 2026-07-28 can make four choices when it opens a `subscriptions/listen` stream. Three are yes-or-no choices about list changes, expressed as the booleans `toolsListChanged`, `promptsListChanged` and `resourcesListChanged`. The fourth names the individual resources to watch, expressed as the string array `resourceSubscriptions`. None of the four is required, so a client includes only those it needs. The object that holds them is the `SubscriptionFilter`, sent in the request's `notifications` field.